Every Friday, the solo founder of a wholesale coffee startup loses the afternoon to updating customer records and assembling a report by hand. Anthropic's "The founder's playbook: Building an AI-native startup" says that in a lean startup this load falls mainly on the founder and taxes time and attention meant for higher-order decisions. Its list includes scheduling, updating the CRM (the customer relationship management system), pulling weekly reports, keeping documentation current, publishing content and tracking compliance requirements. The answer it gives is workflow automation, described as an "on-demand, automated ops team". Recurring operational tasks can be configured to happen automatically with AI tools. The playbook's examples are a CRM that updates when a deal moves, a weekly report that compiles itself, and product documentation updated in sync with product changes.